**"Publish" for legacy Claude artifacts**

"Publish" creates a public link for a legacy artifact, meaning one made in a Claude chat, on Free, Pro, Max, and Ultra plans. The steps are short:

1. Open the artifact you want to publish.
2. Click "Publish."
3. Copy the public link and send it.

Publishing has a second effect. The artifact is added to Artifacts or your library (claude.ai/artifacts), where you can find it again without going back to the original chat.